Refactoring that spans several files, adding test files, changing existing functions, writing new ones and analyzing a codebase all depend on being able to read and write files. Claude gains that ability, and with it the role of a code assistant, through a built-in tool whose JSON schema it already knows. The application provides the functions that do the reading and writing. That feature is the Text Editor Tool, offered as `text_editor_20250728` on Claude 4 and later and as `text_editor_20250124` on prior models.